The thinking-block prefix check in the Messages API verifies that the system prompt, tools and earlier messages before a returned thinking block are unchanged. Models differ in how it applies. Claude Sonnet 5, Sonnet 4.6, Sonnet 4.5, Sonnet 4 and Haiku 4.5 don't run it. Claude Sonnet 5.5 and Haiku 5.5 might accept a request that Claude Sonnet 5.6 rejects. Code that edits earlier turns can therefore work on any of those models and still fail on Claude Sonnet 5.6.